**Q: I've run trials for a while, so I know a privacy breach goes to the IRB. Does the clinical-trial-protocol skill send it anywhere else?**

Yes, to several other parties. Anthropic's clinical-trial-protocol skill, in the anthropics/life-sciences repository, says a confidentiality breach is reported to the sponsor and the IRB (institutional review board), and to participants if identifiable. Mitigation measures are implemented as well. The skill also has the breach reported to the relevant authorities, which depend on the framework involved: OCR (the Office for Civil Rights) for HIPAA, and the supervisory authority for GDPR, the General Data Protection Regulation.